`Anthropic.AuthenticationError` means that the API key used for a Claude API request is invalid. Its sibling in the TypeScript SDK, `Anthropic.RateLimitError`, means that the request was rate limited and should be tried again later. Both extend `Anthropic.APIError`, so a handler tests for them before it tests for that base class.

```typescript
function describe(error: unknown) {
  if (error instanceof Anthropic.AuthenticationError) {
    console.error("Invalid API key");
  } else if (error instanceof Anthropic.RateLimitError) {
    console.error("Rate limited - retry later");
  }
}
```